A math homework platform serves everything from times-table checks to olympiad proofs. To get deeper reasoning on hard problems, its developer has been pasting "think very, very hard" into prompts and wants a proper dial instead.

Claude Opus 5.6 provides one in the effort level, a Messages API setting that controls how much the model thinks. There are five values: `low`, `medium`, `high`, `xhigh` and `max`. A request that names none runs at `medium`, the default for this model. The platform can choose a value per problem and pass it through `output_config` on `client.messages.create` in Python:

```python
client = anthropic.Anthropic()

response = client.messages.create(
    model="claude-opus-5-6",
    max_tokens=16000,
    messages=[{"role": "user", "content": "..."}],
    output_config={"effort": "medium"},
)
```

Times-table checks could swap in `"low"` for less thinking, and proofs could try `"xhigh"` or `"max"` for more.